# Claude apps gateway start-up warnings added in Claude Code 2.1.319

The Claude apps gateway received several new start-up warnings in Claude Code 2.1.319 on November 6, 2026. They covered:

- upstreams that mix AWS GovCloud with other upstreams
- base URL variables in the gateway's environment
- a case where one policy lists a custom model id by name and another policy's `availableModels` also allows it
- policies with no `desktopHome` that rely on `coworkTabEnabled: false` or `chatSessionRetentionDays`, ahead of Claude Desktop's November 10 change